**Review of a draft runbook: swapping the Agent Proxy's interception CA**

The draft below replaces the interception certificate authority (CA) of Claude Code's self-hosted Agent Proxy on a VM. The CA script has already written its output to `/root/ca-out`.

```bash
cp -a /root/ca-out/* /etc/agent-proxy
sudo systemctl restart agent-proxy
```

**The wildcard copies too much.** An interception CA swap uses only `interception-ca.pem` and `interception-ca.crt`. The files `serving-ca.crt`, `tls.crt`, and `tls.key` belong to a different job, renewing the listener certificate, which replaces the serving CA too because the script deletes that CA's key.

**There is no backup.** Run this as root instead:

```bash
cp -a --backup=simple --suffix=-old \
  /root/ca-out/interception-ca.pem /root/ca-out/interception-ca.crt \
  /etc/agent-proxy
```

Add a note that the command must not be repeated, since a second run overwrites the `-old` copies. Add the rollback as well: rename each `-old` file over the new one, then restart the proxy.

**Runners don't trust the new CA yet.** Ahead of the copy, every runner needs the new CA next to the old one, with its fingerprint checked. Running runners must be replaced before the restart so that they start with both CAs, and the runbook should warn that this interrupts sessions.

**Checks and cleanup are missing.** Check the proxy after restarting, then delete `/root/ca-out`, because private keys remain in it.

**One addition for later.** If the proxy's address ever changes, the runners have to be pointed at the proxy again, with a certificate that names the new address.